# Script review: reusing a web login with the MCP Inspector CLI

This script was submitted to run on a remote VM where a web MCP Inspector is running:

```bash
mcp-inspector --cli --server-url https://api.example/mcp --print-handoff

for i in 1 2; do
  mcp-inspector --cli --transport http --server-url https://api.example/mcp \
    --use-stored-auth --method tools/list &
done
```

**The handoff may be rejected.** `--print-handoff` emits JSON with `deepLink`, `portForwardCmd`, `oauthStatePath` and `apiToken`, then exits. The `deepLink` leads a browser to a connected Inspector, but it contains an `autoConnect` token only if this shell exports the same `MCP_INSPECTOR_API_TOKEN` that the web Inspector runs with. The script does not export it, and without it the web client refuses the link.

**The second command does not wait.** `--use-stored-auth` is for a login that is already complete. It looks up stored auth for `--server-url` and injects `Authorization: Bearer`. Run before the human has signed in, it finds no match, lists the stored server URLs and exits `3` with `no_stored_token`.

**The background loop can race.** When a refresh token is stored, `--use-stored-auth` runs the refresh grant first and persists the rotation. It does so on every run, because the stored entry records no expiry. With rotating, single-use refresh tokens, concurrent invocations sharing a state file may compete for the token. A crash between refresh and write-back can likewise lose the rotated one. Both are unlikely, and the recovery is to re-authorize in the web client.

**Suggested version**, with `MCP_INSPECTOR_API_TOKEN` exported first:

```bash
mcp-inspector --cli --server-url https://api.example/mcp --print-handoff

mcp-inspector --cli --transport http --server-url https://api.example/mcp \
  --wait-for-auth 120 --method tools/list
```

The first command gives the human what is needed for the browser login. The second blocks until the token lands and then makes the call with it.